The morning after the Primary Owner applied the HIPAA configuration, a help desk technician gets several tickets: members say Cowork is no longer available to them in Claude Desktop. Nothing changed on their computers overnight.

One likely cause is an organization setting. Applying the HIPAA configuration, whether the unified one (a Claude Enterprise setting for organizations that handle protected health information and have a Business Associate Agreement with Anthropic) or the earlier one for Claude Code (local mode) and Cowork (local mode), can turn Cowork off for the whole organization. The technician should ask an Owner to open **Organization settings > Cowork** at claude.ai/admin-settings/cowork and make sure the **Enable for your organization** toggle is on. This is the first step in confirming the configuration after it is applied, and the next step is to quit Claude Desktop and open it again.